**Decision Guide: Which Unsplash Tool Matches the Job in Claude?**

The Unsplash plugin for Claude, found at claude.com/marketplace/plugins/unsplash, gives access to free, high-quality images from Unsplash. Its marketplace listing gives tool names without descriptions, so this guide matches jobs to tools by what the names say.

**Is the goal to find something?** Look among the search tools.
- For photographs the name is `search_photos`, and for illustrations it is `search_illustrations`.
- Collections and people are covered by `search_collections` and `search_users`.
- Related results point to `search_related`.
- When an image is the starting point, the matching names are `search_by_image` and `upload_image_for_search`.

**Is the goal to read something that already exists?** The retrieval tools start with `get_`.
- A single collection corresponds to `get_collection`, and the assets inside one to `get_assets_from_collection`.
- Several collections at once come under `get_featured_collections`, `get_related_collections` or `get_user_collections`.
- The current user is the subject of `get_current_user`.

**Is the goal to build or change a collection?** Six management tools apply.
- A new collection has two routes, `create_collection` and `create_collection_from_bookmarks`.
- Its contents change through `add_asset_to_collection` and `delete_asset_from_collection`.
- The collection itself is handled by `update_collection` and `delete_collection`.

Two pairs of names are easy to confuse. `search_related` is a search tool, whereas `get_related_collections` is a retrieval tool that names collections specifically. Likewise, `delete_asset_from_collection` refers to an asset within a collection, while `delete_collection` refers to the collection.